**Can the RingCentral Chat plugin for Claude add or manage team members even if my own account isn't allowed to?**

It cannot go around your access, because the listing makes this area subject to user permissions. Within what your permissions allow, the RingCentral Chat plugin lets you search for relevant teams in RingCentral Team Chat, join or leave teams, and manage team members, all from Claude. The listing calls this feature group "Smart Team Discovery & Management." The plugin is a Beta connector, so these functions may change as feedback comes in.